Kofi keeps a second terminal window beside Claude Code. He runs his test suite there, copies the failures, pastes them into the session, and asks what went wrong.

Shell mode in Claude Code collapses those steps into one. When he types `!` at the start of the prompt, followed by his test command, Claude Code runs the command directly, adds its output to the session, and has Claude respond to it. The copying and the second window are no longer needed for this job.

A different first character does a different thing. Typing `/` at the start of the prompt invokes a command or a skill, for example `/theme` or `/tui`. For both characters, the position is the start of the input: `!` first for a shell command, `/` first for a Claude Code command or skill.